**Ranking cache misses by how much they wasted**

A platform engineer at a logistics firm has a list of calls that failed to reuse their cached prompt. He wants to fix the largest losses first and has been estimating their size from character counts.

Cache diagnostics in the Claude Messages API report the size directly. In the response, `diagnostics.cache_miss_reason` explains why the prompt cache missed, and four of its types (`model_changed`, `system_changed`, `tools_changed` and `messages_changed`) carry `cache_missed_input_tokens`. That number is the approximate count of input tokens that would have been read from cache had the prefix matched the previous request.

```json
{"diagnostics": {"cache_miss_reason": {"type": "system_changed", "cache_missed_input_tokens": 18200}}}
```

He can sort his list by this value, treating it as an estimate. His script must check `type` first, because `previous_message_not_found` and `unavailable` have no `cache_missed_input_tokens` field.